Before wiring an API key into the Anthropic Java SDK, check its type and scope. If it is a personal or service account key scoped to the organization, supplying the key is only part of the setup, because requests to the Claude API also have to state a workspace ID. That ID goes in a request header named `anthropic-workspace-id`.